Teams can prepare a handler for restrictions and bans on Claude API user profiles ahead of time, but it won't receive traffic, because Anthropic doesn't send these events. Registration is still allowed in the organization webhooks beta. The moment Anthropic opens an enforcement action maps to `user_profile.enforcement_action_opened`. The end of an action, whether Anthropic resolves it or the `expires_at` time goes by, maps to `user_profile.enforcement_action_resolved`.